Exponential backoff is the right response to temporary failures of the Compliance API's Security posture endpoint, namely a 504 `timeout_error` or a 503 that has no `error_code`. A result that could not be produced is treated differently. The client waits for `retry-after`, retries, and gets in touch with Anthropic support a single time if later runs fail again for one organization. That case arrives as a 503 `overloaded_error` whose `error.details.error_code` is `posture_evaluation_failed`.